A security engineer reviewing the daily-brief quickstart for Claude Managed Agents asks where text injected into a Slack message or pull request could send information if it managed to steer the agent.

Two settings narrow the answer. First, `agents/daily-brief/environment.yaml` holds the sandbox's network allowlist, and the sandbox reaches only `slack.com` and the GitHub MCP server, through which the agent reads GitHub. Second, the toolset's `web_search` and `web_fetch` tools are disabled in `agents/daily-brief/agent.md`. They need separate handling because they run outside the sandbox and are not bound by that allowlist.

According to the quickstart's README, the two measures together leave injected text no route out except the destination channel. For the review, the engineer checks both files: the allowlist in `environment.yaml` and the disabled tools in `agent.md`.